# Code review: unbinding Ctrl+J for the Claude Code VS Code extension

A developer wanted `Ctrl+J` to stop inserting a line break in the prompt box of the Claude Code VS Code extension. Shortcuts can misbehave when the operating system or Claude Code already uses their keys, and here the key belongs to Claude Code. The developer proposed this `keybindings.json`, which is incomplete:

```json
{
  "bindings": [
    {
      "bindings": {
        "ctrl+j": null
      }
    }
  ]
}
```

**Comment 1: the entry needs a context.** The `"ctrl+j": null` line belongs in the `bindings` object of the entry whose `context` field is `Chat`. A complete file looks like this:

```json
{
  "bindings": [
    {
      "context": "Chat",
      "bindings": {
        "ctrl+j": null
      }
    }
  ]
}
```

Anyone who already has the file should add the one line to the existing `Chat` entry, or add a `Chat` entry if the file has none.

**Comment 2: check the location.** The file is `~/.claude/keybindings.json`, unless `CLAUDE_CONFIG_DIR` is set, in which case it lives in the directory that the variable names.

**Comment 3: check the version and reload.** The unbinding needs VS Code extension version 2.1.309 or later. After saving, run **Developer: Reload Window** from the Command Palette.

**Comment 4: know where to look if it still fails.** Should `Ctrl+J` keep adding a line, run **Claude Code: Show Logs**. If the log includes `Ctrl+J in the chat input still inserts a newline`, that message names a problem, and the next step is to fix it.